**What comes back after deleting a service account's workspace membership?**

*Does the Claude API return an empty body when I remove a service account from a workspace, or is there something to parse?*

A successful call to the Delete Service Account Workspace Member endpoint returns a JSON object with three fields:

```json
{
  "service_account_id": "service_account_id",
  "type": "service_account_workspace_member_deleted",
  "workspace_id": "workspace_id"
}
```

The `type` is `"service_account_workspace_member_deleted"`. The `service_account_id` is a tagged ID of the form `svac_...`, and the `workspace_id` is a tagged ID of the form `wrkspc_...`. Both are the IDs named in your delete request. A DELETE against the implicit default-workspace membership also returns 200 while the membership persists, so a successful response alone doesn't confirm removal.